**Q: Say a policy promises no AI in employment decisions, but a person reviews everything the hiring tool does. Surely the policy-monitor skill considers the promise intact?**

It doesn't. This scenario is the illustrative example of a REQUIRED update in the `policy-monitor` skill of the ai-governance-legal plugin (anthropics/claude-for-legal). REQUIRED covers cases where the AI policy makes a commitment that saved work contradicts. In the example, the policy says "we do not use AI in employment decisions," while an AI Impact Assessment approved an AI-assisted hiring screening tool with human review required. The skill's reasoning is that, even with human review, AI is now involved in employment decisions. "We do not use AI" is therefore no longer accurate, and the policy needs updating.